Kwame's build team prepares isolated working copies with an in-house script, and he wants Claude Code to use it whenever it needs a separate checkout.

Two hook events fit, where a hook is a command that Claude Code runs at a lifecycle point. `WorktreeCreate` fires when a worktree is being created via `--worktree`, via `isolation: "worktree"`, or for a background session. It replaces the default git behavior, so Kwame's script takes over the creation step. `WorktreeRemove` fires when a worktree that a `WorktreeCreate` hook created is being removed, which makes it the place for the matching cleanup.

```json
{
  "hooks": {
    "WorktreeCreate": [
      { "hooks": [{ "type": "command", "command": "\"$CLAUDE_PROJECT_DIR\"/.claude/hooks/create-worktree.sh" }] }
    ],
    "WorktreeRemove": [
      { "hooks": [{ "type": "command", "command": "\"$CLAUDE_PROJECT_DIR\"/.claude/hooks/remove-worktree.sh" }] }
    ]
  }
}
```